**Someone told me the Concentriq LS plugin for Claude includes tools for image embeddings. True?**

Yes, that is true. The tool list of the Concentriq LS plugin, which connects Claude to pathology images in Concentriq LS, includes four tools with embeddings in their names: `estimate_embeddings_job`, `get_embeddings_job_status`, `get_image_embedding_details` and `list_embeddings_models`. Going by those names, they estimate an embeddings job, check the status of an embeddings job, fetch embedding details for an image, and list the embeddings models. They appear in the plugin's Claude marketplace listing together with tools for annotations, images, folders, image sets and analyses.